An architecture firm's internal agent works with uploaded floor plans, and the developer writing the backup job has so far dumped only the database. She wants to know whether that dump contains the plans themselves.

It doesn't. In self-hosted Claude Managed Agents, where you run the server, its database, and the sandboxes, turning on the Files API splits each file's data between two places. The server keeps the file's contents in your file store, which is either a bucket or a directory. The database holds the file's name, size, and owner.

Her database dump thus records that a plan exists, how large it is, and who owns it, but not the drawing. To preserve the drawings, the backup job also has to cover the bucket or directory that serves as the file store.